Self-serve Claude Enterprise, the plan bought online, accepts a credit card or an ACH bank transfer, and it takes payment in USD only. Sales-assisted Claude Enterprise, the plan bought through Anthropic's Sales team, accepts credit card, ACH, or invoicing and supports multiple currencies. One exception applies on the sales-assisted side: when an invoice is $50,000 or more, bank transfer by ACH or wire is the only available way to pay it.